**`reserialized` in preserved thinking**

The pattern `reserialized`, with kind `blocks_modified`, means that many blocks of different types differ slightly from what was sent before. The Claude API reports it from the prefix check, which confirms that the conversation ahead of a replayed `thinking` block is unchanged. The cause is a lossy round trip through the application's own message model, which alters interior whitespace, number formatting, keys or text. Look for `from_dict`/`to_dict`, JSON re-encoding of history, and `.strip()` on content. The fix is to persist and replay the wire JSON and never rebuild messages from domain objects.